**Q: Before I add the Airwallex connector to Claude, can someone give me the full list of tools it exposes?**

The Airwallex Developer Model Context Protocol (MCP) server lists 12 tools in its Claude marketplace entry:

- `create_transfer`
- `list_transfers`
- `simulate_transfer_result`
- `list_beneficiaries`
- `get_fx_quote`
- `list_global_accounts`
- `get_balances`
- `simulate_create_deposit`
- `create_payment_link`
- `list_payment_links`
- `search_public_docs`
- `read_integration_best_practices`

Judging by their names, the tools span transfers, beneficiaries, FX quotes, global accounts, balances, deposits, payment links and documentation. Developers get started with the server using their Airwallex sandbox credentials.